**Traditional FinOps tools compared with Pelanor's Claude-based platform**

FinOps tools help companies understand and manage what they spend on cloud infrastructure. Anthropic's case study of Pelanor, a FinOps platform built on Claude, describes enterprise cloud costs as a black box. Companies spend millions on shared Kubernetes clusters, databases and AI workloads, yet they cannot work out which teams, products or customers drive the costs. The comparison below follows the case study's account of each approach.

| Question | Traditional tools and manual work | Pelanor with Claude |
|---|---|---|
| What is shown? | Billing summaries only | Relationships between infrastructure costs and business activities |
| Can spending be tied to a cause? | A spike cannot be linked to the feature launch or customer surge behind it | Costs are attributed down to individual customers, features and code changes |
| How long does an insight take? | Weeks of analysis | Seconds |
| How is a spike explained? | Manual root cause analysis | An automatically generated report |

The first row reflects a design choice. Pelanor built its platform to make Claude an expert in each customer's specific cloud environment, so it connects spending to applications, features, teams and even individual users.

The last row concerns work that nobody has to request. On Pelanor's platform, Claude automatically monitors for cost anomalies, and when costs spike, customers receive a report on what happened, why it happened and who to contact. The case study says this eliminates the need for manual root cause analysis.